**Keeping a parseable format in the final meta-summary**

*My per-chunk legal summaries are nicely structured. What should the last Claude call say so the combined version is too, gaps included?*

In meta-summarization, the final prompt merges the chunk summaries. Wrap them in `<chunked_summaries>` tags, list the details to extract, request bullet points nested within an XML header per section, and ask for "Not specified" wherever information isn't explicitly stated, with no preamble. In Python, with `chunk_summaries` as a list of strings and `details_to_extract_str` holding one detail per line:

```python
final_summary_prompt = f"""
You are looking at the chunked summaries of multiple documents that are all related.
Combine the following summaries of the document from different truthful sources into a coherent overall summary:

<chunked_summaries>
{"".join(chunk_summaries)}
</chunked_summaries>

Focus on these key aspects:
{details_to_extract_str}

Provide the summary in bullet points nested within the XML header for each section. For example:

<parties involved>
- Sublessor: [Name]
// Add more details as needed
</parties involved>

If any information is not explicitly stated in the document, note it as "Not specified". Do not preamble.
"""
```

Pair it with the system prompt "You are a legal expert that summarizes notes on one document."